Ananya built a Claude skill, a saved set of instructions, that drafts methods paragraphs from her lab notes. Some drafts feel right and others feel off, but she judges them by mood and cannot say afterwards why she accepted one and rejected another.

What she lacks is an eval. As taught in the Claude Academy course AI Fluency for Scientists (beta), an eval is a reusable way to tell whether a skill did a good job. It has two parts: it names the attributes of a good output, and for each attribute it says what passing looks like. Ananya might name the attribute "reagent amounts are accurate" and pass it when every amount in the draft matches her notes. She can then apply the same check to every draft the skill produces.